**claude.ai/move-claude-science and desktop app projects**

The page claude.ai/move-claude-science is where a former user of the Claude Science desktop app adds old projects to Claude. The step is required because those projects stay on the computer or server where the app was used. Until the user adds them, they don't appear in Claude. The desktop app has closed, and Claude Science now runs inside Claude.